**Why a Bedrock IAM policy isn't enough for Mantle in Claude Code**

An IAM identity that holds only the `bedrock:` actions from the standard Claude Code policy is not authorized for Mantle, the Amazon Bedrock endpoint that uses the native Anthropic API shape. The reason is that Mantle defines separate IAM actions with a prefix of its own. To let Claude Code run inference there, grant `bedrock-mantle:CreateInference`. To let it count tokens there, grant `bedrock-mantle:CountTokens`.